A developer tuning a ski-resort lift-status assistant notices that his summary page and `report.html` give different averages. He had typed the baseline figure from memory and averaged the remaining attempts as one flat list.

Both habits break the defaults for hand-written results pages in Claude's hillclimb workflow, which tries variants against an eval set in rounds. No number is ever typed in. After the report builder has run, his script computes each figure from the files: `results.jsonl`, `_state.json` (the split and the best variant), `errors.jsonl` and `vN/change.*`. Per-case scores come from `trajectory/scores.tsv`, which the builder writes.

Means follow the builder's method: average per case over status-ok reps (repetitions), then average over cases. If one case has ok reps scoring 1, 1 and 1 and another has a single ok rep scoring 0, the mean is 0.5, whereas pooling all four gives 0.75.